**Q: First time trying this. Anything I have to do before asking Claude in Chrome to grab my analytics numbers?**

One step is required: log into your analytics tools in Chrome first. If you want metrics from Amplitude and Mixpanel, sign in to both before sending your request. Claude in Chrome, the browser extension, gets to dashboards and reports by using your own browser sessions, so those logins are what give it access. Once you're signed in, describe which metrics you want and which tool each one comes from, and Claude handles the navigation and extraction from there.